**Q: I'm on a Mac and install pretty much everything with Homebrew. I assumed rustup was the only documented way to get rust-analyzer for Claude Code's rust-analyzer-lsp plugin. Is that so?**

No, Homebrew is a documented route too. For rust-analyzer-lsp, the Rust language server plugin for Claude Code in Anthropic's anthropics/claude-plugins-official repository, the README gives this command for installing rust-analyzer on macOS:

```bash
brew install rust-analyzer
```

The belief probably comes from the fact that the README marks rustup as the recommended method, using `rustup component add rust-analyzer`. Being recommended does not make it the only option, and Homebrew on macOS has its own entry among the installation methods.